Being open to all customers doesn't mean that every feature of the current Fable reaches every organization. Suppose a data extraction pipeline is designed around structured outputs and its owner's organization uses CMEK. That combination rules the feature out on Claude Fable 5.2, whose ID is `claude-fable-5-2`, so the pipeline can't depend on structured outputs with this model.